A product manager for contract software is deciding which actions to expose to Claude. Looking up agreements seems simple, but his team also wants to let it send a document out, and he is unsure whether that belongs in the integration.

Anthropic's connector guide for the Claude for Legal plugins (CONNECTORS.md in anthropics/claude-for-legal) asks for read-heavy tools: search, fetch and list. These retrieve information without changing anything. Write tools, such as create, send or file, come with a condition: they need an explicit confirmation prompt on the client side. The guide also asks that the connector's tool descriptions say so.

For his connector, the MCP server that exposes the product to Claude, most tools would be for searching, fetching and listing. The send tool's description would state that an explicit client-side confirmation prompt is required.